When a subagent in the TypeScript Agent SDK should run on the same model as the agent that spawned it, say so explicitly with the alias `'inherit'`. Leaving the choice blank hands it to Claude Code, which follows the subagent model order. To pin a particular model, give a full model ID or an alias like `'fable'`, `'opus'`, `'sonnet'` or `'haiku'`. All of these values go in the `model` field of `AgentDefinition`, the type describing a subagent defined in code.

```typescript
const agent: AgentDefinition = {
  description: "Use for design review",
  prompt: "You review designs.",
  model: "inherit"
};
```